**How Anthropic's Compliance review API types a stored call**

The stored copy of a single call has its own type in Anthropic's beta Compliance review API, the API for messages that Anthropic flagged for an organization's review. Just one variant is listed for that stored copy:

```
BetaComplianceReviewCreateMessageContent
```

The type to which this variant belongs, summarized by Anthropic as "The stored copy of one call," goes by the name `BetaComplianceReviewMessageContent`.